An engineering manager receives usage metrics for the whole department as one lump. She wants to see how much comes from the payments team compared with the search team, and which repositories account for the most activity.

Claude Code 2.1.161 made that breakdown possible. From that version, the values in `OTEL_RESOURCE_ATTRIBUTES` are included as labels on metric datapoints. Because each datapoint carries those labels, usage metrics can be sliced by custom dimensions such as team or repo. If each group sets `OTEL_RESOURCE_ATTRIBUTES` with values that identify its team and repository, those values travel with the datapoints that Claude Code emits, and she can split the totals along either dimension.